**Device intelligence without dashboards**

Getting answers about device intelligence data without opening dashboards or correlating records by hand is what Fingerprint promises to Claude users. In the company's description, the user asks a question in conversation, Claude runs the query against that user's workspace, and insights come back in seconds. The product that makes this possible, by Fingerprint's account, is the Fingerprint connector in the Claude marketplace, also called the Fingerprint MCP Server.